**Q: I thought OAuth revocation only worked if you had the token in hand. Can Claude Platform OAuth revoke using anything else?**

It can. The revocation endpoint of Claude Platform OAuth (beta), `https://auth.claude.com/v1/oauth/revoke`, follows the token revocation standard, RFC 7009, and it accepts more than tokens. It also takes a connection ID, which identifies the record of a link to your app, or a user profile ID, which identifies the record in your organization that stands for a customer.

The parameters are `token`, `connection_id`, and `user_profile_id`. Send exactly one of them per request, because sending none or more than one returns `invalid_request`.